Before shipping, the developer of a bus-timetable digitizer wants one known case to check the position math against. An A4 page scanned at 1075x1520 works well.

For a model on the standard resolution tier, the Claude API resizes that scan to 924x1307, and Claude's coordinates refer to the smaller image. Suppose Claude places a table corner at (462, 653.5). In Python:

```python
import math

def resized_size(width, height, max_edge=1568, max_tokens=1568):
    def fits(w, h):
        cols, rows = math.ceil(w / 28), math.ceil(h / 28)
        return cols * 28 <= max_edge and rows * 28 <= max_edge and cols * rows <= max_tokens

    if fits(width, height):
        return (width, height)
    if height > width:
        resized_h, resized_w = resized_size(height, width, max_edge, max_tokens)
        return (resized_w, resized_h)
    aspect_ratio = width / height
    lo, hi = 1, width
    while lo + 1 < hi:
        mid = (lo + hi) // 2
        if fits(mid, max(round(mid / aspect_ratio), 1)):
            lo = mid
        else:
            hi = mid
    return (lo, max(round(lo / aspect_ratio), 1))

def to_relative_coordinates(x, y, original_width, original_height,
                            max_edge=1568, max_tokens=1568):
    resized_w, resized_h = resized_size(
        original_width, original_height, max_edge, max_tokens
    )
    return (x / resized_w, y / resized_h)

rel_x, rel_y = to_relative_coordinates(462, 653.5, 1075, 1520)
print((rel_x * 1075, rel_y * 1520))  # (537.5, 760.0)
```

Dividing 462 by 924 and 653.5 by 1307 gives 0.5 on each axis, so the corner sits at (537.5, 760.0) on the original. These figures hold for the standard tier; high-resolution-tier models use `max_edge=2576, max_tokens=4784`.